**Switching to a model without async support**

A used-car parts finder wants to keep a model that rejects its requests with `does not support async tools`. The fix is to turn the async calls into ordinary calls, each with one final result, and then take the wait tool out of `tools`. The developer wonders how far the deletion must reach.

Remove the entry only after the conversion, and only when an error's fix calls for it, as this one does. Every `tool_addition` or `tool_removal` block that refers to the wait tool has to go along with it. Earlier wait calls that Claude made, and their results, can remain in `messages`. Expect a cost on the next Messages API request: removing the wait tool invalidates the prompt cache from the start.